A team lead reviewing a pull request notices that her colleague's Windows app tries to join a Zoom meeting as soon as the sign-in call returns without an error. She asks whether that return value proves the token was accepted. In the Zoom Windows Meeting SDK it does not. `SDKAuth` returning `SDKERR_SUCCESS` only means the call was made. The actual result arrives later through the `onAuthenticationReturn` callback, and the app must wait for it. The Zoom plugin's example, in Anthropic's knowledge-work-plugins repository, makes the distinction visible: after a successful `SDKAuth` it prints "SDKAuth called successfully, waiting for callback...", and it sets `g_authenticated` to true only when the callback delivers `AUTHRET_SUCCESS`. The callback can instead report failures such as `AUTHRET_JWTTOKENWRONG`, an invalid token. While waiting, the app has to process Windows messages so the callback can arrive.